**Q: Our service still sends `claude-opus-4-5` to the Claude Messages API. Can we leave it that way indefinitely?**

No. The `model` value `claude-opus-4-5` is deprecated and will reach end-of-life on January 22, 2027. Anthropic's recommended migration target is `claude-opus-5-5`, described as powerful intelligence for coding, knowledge work and long-running agents. Switching to the dated ID does not help, because `claude-opus-4-5-20251101` has the same deprecation date and the same target.

```json
{
  "model": "claude-opus-5-5",
  "max_tokens": 1024,
  "messages": [{"role": "user", "content": "Hello, Claude"}]
}
```

Update the `model` field in your `POST /v1/messages` requests before that date.